**Google sign-in in Claude Code's `/login`**

Google sign-in is an option that Claude Code 2.1.340 added to the `/login` command. It is meant for organizations that meet two conditions: they use Vertex AI, and they are managed in Anthropic's Enterprise Admin Console. When someone in such an organization signs in this way, Claude Code uses the Google sign-in instead of that person's own gcloud credentials.